**Q: Is Claude for Government still in beta?**

No. Anthropic announced on September 30, 2026 that Claude for Government was generally available, and the announcement named two groups of customers: federal agencies and state agencies. Before that date the platform had been in public beta since July. Claude for Government is Anthropic's platform for delivering Claude's coding and agentic work capabilities through a FedRAMP High authorized environment. The September 30 announcement marked the end of the public beta period and the start of general availability, so an agency at either the federal or the state level could use the generally available product from that day.